A team that wants different prompts or different steps for its particular technology stack can fork the files and edit them. That option exists for Anthropic's Code Modernization plugin for Claude Code because the commands, agents and workflows that make it up are markdown and JavaScript, released under the Apache 2.0 license.